**What Workload Identity Federation replaces**

Workload Identity Federation supplies an application with short-lived Claude API access tokens, which means no long-lived Claude API key exists to leak. For a Claude Managed Agents (beta) workload it is the preferred way to authenticate to the Claude API, using a federation rule enabled only in that workload's workspace. Where federation cannot be used, the alternative is an API key scoped to the same single workspace.